**Q: Init params for Zoom Video SDK on Windows. What values does the Zoom plugin sample use?**

The Session Join Pattern example in the Zoom plugin, found in Anthropic's knowledge-work-plugins repository, sets six fields on `ZoomVideoSDKInitParams`, the struct passed to the SDK's `initialize` call. The domain is `L"https://zoom.us"`, logging is switched on with `enableLog = true`, and the log file prefix is `L"zoom_video_sdk"`. The three raw data memory modes, for video, share and audio, all get the same value, `ZoomVideoSDKRawDataMemoryModeHeap`.

```cpp
ZoomVideoSDKInitParams params;
params.domain = L"https://zoom.us";
params.enableLog = true;
params.logFilePrefix = L"zoom_video_sdk";
params.videoRawDataMemoryMode = ZoomVideoSDKRawDataMemoryModeHeap;
params.shareRawDataMemoryMode = ZoomVideoSDKRawDataMemoryModeHeap;
params.audioRawDataMemoryMode = ZoomVideoSDKRawDataMemoryModeHeap;
```